# Decision guide: does your Claude for government organization need its own seat tier?

A seat tier determines a user's Claude models and spending allowance. What an organization owner should do depends on how the organization's tiers came to exist.

**Your agency buys seats.** Anthropic sets up Anthropic-managed tiers, and you don't need to create any. You can't delete them or alter what they allow, and their spend limits are hidden. They don't draw from credits, so an empty billing account doesn't stop their users. You can still make one the starting tier: open it under **People > Tiers**, select **New members start here**, and click **Save**. Doing so turns that setting off for any other tier.

**You want to choose models and limits yourself.** Create a self-managed tier. Only your organization can use it, and it has no seat limit unless one is set. This path requires that your tenant has allowed organizations to manage their own seat tiers. Without a **New seat tier** button, ask a tenant administrator to turn that setting on, or contact your Anthropic representative if it is already on.

**A banner begins "Anthropic has provided default seat tiers".** Anthropic set this tier up, but it is a self-managed tier awaiting your review. Click **Review seat tiers**, then either change it in the **Edit** form and click **Save**, or click **Keep these values**.

| Action | Self-managed | Anthropic-managed |
|---|---|---|
| Change what it allows | Yes | No |
| Delete it | Yes, permanently | No |

Deleting a self-managed tier is refused while users are assigned to it or a mapping on the **Group mappings** page points at it.